**Keeping sessions in the projects folder**

A small architecture firm keeps its scripts in one projects folder on each Mac. Elena, who looks after the machines, has been telling staff to open coding sessions only there, and people forget.

The Claude Desktop key `allowedWorkspaceFolders` enforces it. The folders she lists become the allowed roots, and the app refuses to start a Code session outside an allowed root. Where the sandbox is running, shell commands also can't create or change most files outside those roots. The sandbox applies on macOS, needs `bubblewrap` and `socat` on Linux, and isn't applied to shell commands on Windows devices.

The key leaves reading open: shell commands can still read files outside the roots. The exceptions are files hidden by `blockReadsOutsideWorkingDirectories`, which limits reads outside the session's folder and allowed roots, or by a `Read(…)` rule.